A single Ruby class in a dog-walking marketplace has grown to do everything: it defines the AI assistant, edits its instructions, and also starts a chat for each pet owner. The developer wants a principled line along which to split it.

Claude Managed Agents draws that line between two planes. The control plane is the creating and updating of agents and environments. In the recommended setup the `ant` CLI owns it, syncing version-controlled definition files with `ant apply`. The data plane is the running of sessions with the stored agent ID, and it belongs to the application's own code.

Applied to the marketplace, the `client.beta.agents.create` and `client.beta.agents.update` calls leave the class and become files for the CLI. The `client.beta.sessions.create` calls stay in Ruby. In-code creation remains available for cases that must be provisioned programmatically.